# Design Note: Porting Spend Cap Handling Across Claude API SDKs

A team with services in several languages wants each one to recognize `enforced_spend_limit_reached`, the Claude API error code for the monthly spend cap. The latest SDKs support catching by error code, by HTTP status, by connection failure, or as a general error response. This design works at the error code level and has two paths.

**Path A: ordinary error responses.** Each code has a class or constant bearing its name. Python uses `anthropic.EnforcedSpendLimitReachedError`, TypeScript `Anthropic.EnforcedSpendLimitReachedError`, and Ruby `Anthropic::EnforcedSpendLimitReachedError`. Java has `com.anthropic.models.EnforcedSpendLimitReachedException`, PHP `Anthropic\EnforcedSpendLimitReachedException`, and C# `Anthropic.Models.AnthropicEnforcedSpendLimitReachedException`. Go provides `anthropic.ErrorCodeEnforcedSpendLimitReached` and Rust `ErrorCode::EnforcedSpendLimitReached`.

**Path B: error events.** An error event is an error delivered inside a stream that has already started. A code's class does not catch it. The type to handle is `APIStatusError` in Python, `APIError` in TypeScript, `SseException` in Java, `APIStatusException` in PHP, `AnthropicSseException` in C#, `*anthropic.Error` in Go, and `StreamError::Event` in Rust.

Such an event can have an error code. The accessor is `error_code` in Python and Ruby, `errorCode` in TypeScript, `errorCode().orElse(null)` in Java, `getErrorCode()` in PHP, `ErrorCode` in C#, `ErrorCode()` in Go, and `error_code()` in Rust. Most languages compare against the string `"enforced_spend_limit_reached"`. Ruby compares against `:enforced_spend_limit_reached`, while Go and Rust reuse their names from Path A.

**Extending to other codes.** `ErrorDetails` in the API reference lists every code, and each SDK method's doc comment gives the class or constant for the codes it can return. Namespaces may differ from one code to another, so a search of the SDK's source code by class name is the way to find one.